**How to turn on basic streaming for Claude with the Python SDK**

These steps use Anthropic's Python SDK and assume that `client` is your configured SDK client (for instance for Claude on Google Cloud's Vertex AI), `model` holds the model name, and `add_user_message` is a helper function of your own that adds a user message to the list.

**1. Add `stream=True` to the `messages.create` call and loop over the result.**

```python
messages = []
add_user_message(messages, "Write a 1 sentence description of a fake database")

stream = client.messages.create(
    model=model,
    max_tokens=1000,
    messages=messages,
    stream=True
)

for event in stream:
    print(event)
```

The call now gives you a stream of events to iterate over, and the loop prints each one.

**2. Check the first lines of output.** The printout opens with a `RawMessageStartEvent`, followed by a `RawContentBlockStartEvent`. These correspond to the first two event types. MessageStart announces that a new message is on its way, and ContentBlockStart opens a new block that contains text, tool use, or other content.

**3. Follow the rest of the sequence.** Claude sends the event types in this order:

1. MessageStart
2. ContentBlockStart
3. ContentBlockDelta, repeated
4. ContentBlockStop
5. MessageDelta
6. MessageStop

**4. Find the text.** The description of the fake database is spread across the ContentBlockDelta events. Each holds a chunk of the text that Claude generated, which makes them the events to read when you want to show the reply to a user.